**One customer's job needs another model and a narrower tool list. Do I have to build a second agent in Claude Managed Agents just for that?**

Not for a single session. Normally `model`, `system` and `tools` live on the agent object made by `client.beta.agents.create`, and a session picks them up by referencing that agent. When one session needs something different, pass the `agent_with_overrides` form in the `agent` field of `client.beta.sessions.create` in the TypeScript SDK. It can override any of those three settings.

The override holds for that one session only, and other sessions keep taking their settings from the agent object. An existing agent is still required, since the override changes its configuration for the session rather than replacing the `agents.create` step. Take the exact TypeScript field layout of `agent_with_overrides` from the SDK repository or the docs page instead of guessing it.